Starting on trusted sites is what Anthropic recommends to users of Claude in Chrome, its browser extension. The advice comes with Anthropic's statement that it continues to search for new attacks and builds the lessons into every model it releases. The threat in question, which Anthropic describes as a moving target, is prompt injection: instructions that malicious actors hide in a web page, an email, or a document.